Expiry tracking is unnecessary for message threads, the beta feature in which the Claude Messages API keeps a conversation for a short time. Your code does not have to measure how long ago the last response arrived. Send the continue request whenever the next turn is ready. If the API answers with the 404 error `thread_not_found`, replay the conversation by sending all of it, with `system` and `tools`, in a new create request.